**A breakdown that misses the total costs trust**

If an owner adds up a report's columns and reaches a number other than the stated total, that owner doubts every report that follows. Checking the sum before delivery catches the mismatch. When the difference is real, such as USD 1,300 of unallocated invoices with no location set separating a USD 41,900 location breakdown from USD 43,200 in total sales, the report should name the amount and explain it, since disclosure earns more trust than concealment. Anthropic's Small Business plugin gives Claude this instruction and reasoning in its report-builder skill.